**Worked example: sorting three Claude Enterprise sessions by Compliance API endpoint**

An administrator in a Claude Enterprise organization has three sessions to look up. The Compliance API separates them by where they ran.

*Session A is a Cowork session started on claude.ai mobile.* It counts as a cloud session. Transcripts of Cowork sessions started on claude.ai web or mobile arrived in beta on August 3, 2026:

```http
GET /v1/compliance/apps/sessions/remote
GET /v1/compliance/apps/sessions/remote/{session_id}/messages
```

The first call lists sessions, and the second returns the transcript of one.

*Session B is a Claude Code session on an engineer's laptop, and session C is Cowork on an analyst's desktop.* Both ran on users' machines, which the Compliance API began covering in beta on August 11, 2026:

```http
GET /v1/compliance/apps/sessions/local
GET /v1/compliance/apps/sessions/local/{session_id}
GET /v1/compliance/apps/sessions/local/{session_id}/messages
```

In order, these give the list across the organization, one session's metadata, and its transcript.

All three lookups use the organization's existing Compliance Access Key with the `read:compliance_user_data` scope. The session endpoints left beta for Cowork and Claude Code on August 26, 2026.

*Follow-up: the engineer in session B says that one prompt was denied.* If the organization uses Inference hooks, the place to look is the compliance Activity Feed, which records every denial. Inference hooks entered beta for Claude Enterprise organizations on August 5, 2026. With them, each governed prompt across claude.ai, Cowork and Claude Code is held until the organization's AI security server gives an allow or deny verdict, and inference proceeds only after that. Requests to the server are signed, and failure handling is configurable.